**Q: A test user approved our Linked billing app, and then I realized I never picked a default workspace. Do they have to go through approval from scratch?**

Not if you move quickly. In the Linked billing beta on Claude Platform, linking ends with your back end exchanging a one-time code for a connection to the customer's organization. When the OAuth app has no default workspace (the workspace of your organization where customers' access tokens run), that exchange is refused with `unauthorized_client`.

The refusal leaves the code unused. Set the default workspace on the app's **Client authentication** tab in the Claude Console, then send the very same code again within its 5 minutes. A saved change can take a few minutes to reach `auth.claude.com`, so that window is tight.